An audit associate spends most of her day moving between her inbox and her spreadsheets. Her firm is adopting Anthropic's finance plugin, and she asks which product it comes set up with for mail and which for office documents.

One product covers both. The finance plugin in the `anthropics/knowledge-work-plugins` GitHub repository treats email and office suite as two separate connector categories, with the placeholders `~~email` and `~~office suite`. A placeholder is the name that plugin files use for whatever tool the user connects in that category. Microsoft 365 is the included server for each of the two, and the plugin's connector table names no other options for either one. The plugin's general rule is that any MCP server in a category works, but Microsoft 365 is the only product it names for these two.